# Design note: a token-limit alert from Claude Desktop on 3P telemetry

**Goal.** Notify the help desk when a user of Claude Desktop on third-party (3P) hits the token limit that administrators set, using data from the OpenTelemetry export.

**Signal.** The event is `custom3p_token_limit_reached`, available in Claude Desktop 20.12914.0 or later. Its tokens counted, limit, and minutes until reset supply the alert text.

**Filter.** The event belongs to the `claude-desktop` stream, whose log level comes from `otlpDesktopLogLevel`. Match on the event name, because the stream also carries `builtin_m365_call`, `desktop_local_policy_check_failed`, `desktop_ssh_policy_check_failed`, `desktop_ssh_sandbox_check_failed`, `lam_vm_edr_extension_install_completed`, and `lam_vm_edr_extension_install_failed`.

**Deduplication.** A device can send the event more than once in the same window, for example after the app restarts. The alert counts users once each and does not count raw events.

**User key.** Every record on the streams from the app, the Claude tab, and Code sessions carries two resource attributes: `process.owner`, the operating-system login name, and `enduser.id`, the identity shown in the account menu. They exist only in this export, not in Anthropic-bound telemetry. The alert keys on `enduser.id`, which is not always an email address:

| Sign-in | `enduser.id` |
| - | - |
| Carries identity claims (Workforce Identity Federation, Google sign-in on Google Cloud's Agent Platform) | Identity from the provider's claims, normally an email address |
| No claims, device managed from the Enterprise Admin Console | Claude account email address |
| No claims, other devices | Operating-system login name |

A static key, a credential helper, an application default credentials file, in-app AWS sign-in, and a named AWS profile all fall in the no-claims rows.